Customers of a farm-equipment dealer usually chat with its assistant on the web, but some replies go out by text message and must be short. Gluing a length limit onto the customer's own words feels wrong, and the limit should not outlast that reply.

A turn-scoped system message in the Claude Messages API fits. With the Python SDK, call the beta endpoint, pass the beta name in `betas`, and append the instruction after the user turn with `clear_at` set to `"next_user_message"`:

```python
client = anthropic.Anthropic()

response = client.beta.messages.create(
    model="claude-opus-5-6",
    max_tokens=4096,
    messages=[
        {"role": "user", "content": "How do I winterize my sprayer?"},
        {
            "role": "system",
            "clear_at": "next_user_message",
            "content": "This reply goes out by text message: keep it under 50 words.",
        },
    ],
    betas=["mid-conversation-system-clear-at-2026-08-21"],
)
```

Claude Opus 5.6 receives the limit as a system instruction for this turn. Once a later user message exists, the text stops reaching the model, and the message stays in the history unchanged.